A finance director is comparing support vendors whose brochures all boast large percentages. He asks which measure actually connects to money saved.

Gradient Labs, a maker of Claude-powered customer support for financial institutions, answers with the resolution rate. Rather than focusing solely on automation percentages, it prioritizes resolution, meaning end-to-end handling of a query without human intervention. "We focus on achieving 80-90% resolution rates, which leads to real operational savings," said Dimitri Masin of Gradient Labs in Anthropic's case study. The case study explains the reasoning: competitors might automate simple queries with minimal impact, while high resolution rates translate to substantial time savings for financial institutions. The director can apply the distinction by asking each vendor how many queries finish with no person involved.